The pre-built Agent Skills from Anthropic target common document tasks with four file types: PowerPoint, Excel, Word and PDF. An Agent Skill is a package of instructions, metadata and optional resources that Claude uses when it is relevant. These pre-built ones can be reached through the Claude API and on claude.ai. They are also offered on some cloud platforms.